A General App is the Zoom app type used to run Zoom Realtime Media Streams (RTMS) for meetings and webinars. The `zoom-rtms` skill in the partner-built Zoom plugin (anthropics/knowledge-work-plugins) gives these setup steps. At marketplace.zoom.us, go to Develop -> Build App and choose General App -> User-Managed. Under Features -> Access, turn on Enable Event Subscription. Use Add Events and search "rtms" to select the RTMS events. Finally, open Scopes -> Add Scopes and search "rtms" again to add the RTMS scopes.